**I supervise a clinic and we've refined our own intake form over the years. My understanding is that Claude for Law School Clinics builds its templates from my form, and only uses generic questions if I don't hand one over. Is that right?**

Yes. In the Claude for Law School Clinics plugin, the practice-area intake templates are populated at cold-start from the supervising professor's intake form, or from several forms if you supply more than one. If the professor provides none, the `/client-intake` skill uses the default question sets found in Step 2 of `client-intake/SKILL.md`. Those defaults are the fallback for a clinic that gave the plugin no form.